In a museum's visitor-guide app, one Claude model answers directions questions and another handles art history, each with its own prompt, inside the same chat. Some hand-offs return errors even though neither prompt has changed.

Preserved thinking runs two checks on a replayed `thinking` block. The model check asks whether the current model reads blocks from the model that wrote it; the prefix check then asks whether the conversation before the block is unchanged. A model switch alone never fails the prefix check, but differing `system` or `tools` do when one model checks the other's blocks.

For chats already running, the app keeps each model's last version and sets `prefix_mismatch_behavior` to `"drop_block"` on the requests of the model doing that checking. `"drop_block"` needs `adaptive` thinking. Without it, the app moves to one shared `system` and `tools` and deletes all earlier thinking once.